Planning the spring 2026 roadmap for a chemistry lab's experiment design assistant, the engineering manager listed every dependency with an end date. One line read `claude-opus-4-20250514`, and she needed to know how much time was left and what to move to.

That ID is Claude Opus 4. Anthropic announced its deprecation on April 14, 2026, with retirement on the Claude API scheduled for June 15, 2026. Deprecation was the advance notice, and retirement was the deadline for the migration.

The recommended replacement was Claude Opus 4.8. The manager's task was to move the assistant from Claude Opus 4 to Claude Opus 4.8 and test the lab's prompts on it ahead of June 15, 2026. The same announcement covered Claude Sonnet 4, which had a different recommended target, Claude Sonnet 4.6.